The data retention requirement for Covered Models, a group that includes Claude Opus 5.6, reaches the advisor role of the beta advisor tool, in which one model gives strategic guidance to the executor model running the task. The requirement is 30-day data retention, with one exception: organizations that qualify to use Covered Models with zero data retention. If a Covered Model is named as advisor and the organization or workspace doesn't meet the requirement, the request fails.